Run 1 of the Claude Code Migration Kit, which moved toml 0.10.2 from Python to TypeScript, ended with a full port. The code was clean under strict tsc (the TypeScript compiler) and passed its smoke and round-trip tests. A 12-scenario parity referee compared it with the live Python original and scored 12/12 byte-identical after JSON normalization. The matches included error messages with line/column positions, plus one bug-for-bug check in which both implementations emit the same defective output for embedded control characters.